A venture investor's analyst is checking two models. One shows a young company losing money at the bottom line. The other shows a company keeping a larger share of sales as final profit than as gross profit. She needs to know which is the real problem.

The 3-statement-model skill in Anthropic's anthropics/financial-services repository treats the two cases differently in its margin reasonability flags. Net Margin below 0% is a FLAG for net losses, which may be acceptable in a growth phase. Net Margin greater than Gross Margin is an ERROR, and the skill attributes it to a formula issue.

She notes the first company's losses as flagged and considers whether it is in a growth phase. In the second model she goes looking for the faulty formula.